**Copy mode for Claude Code `command` plugin sources**

Copy mode is the default for a `command` plugin source, a marketplace entry whose shell command prints a plugin directory's path. Claude Code copies the printed directory into the plugin cache and hashes the copied files to derive the plugin version. Once the command has exited, the tool that produced the directory is free to delete or rewrite it. If a later run of the command yields identical files, Claude Code treats the plugin as up to date.

```json
{
  "name": "formatter",
  "source": {
    "source": "command",
    "command": "my-tool claude-plugin-path",
    "mode": "copy"
  }
}
```